A solutions architect is sketching how several AI workers might split up the job of assessing an insurance application, and where people would stay in charge. She looks for a division of labor that a real insurer has considered.

Anthropic's AIG case study describes one. AIG was exploring teams of purpose-built agents, built and deployed with Anthropic's help, that could amplify what its underwriting teams can do. In one scenario under consideration, four agents share the work. One takes in submissions and extracts data. Another checks risk against underwriting guidelines. A third benchmarks pricing against portfolio targets. A collaboration agent then pulls their work together. Underwriters oversee every decision, which answers her question about the human role. When she cites this design, the architect should label it as a scenario that AIG was considering, since the case study does not present it as deployed.